To keep one mock server alive through several test runs of the Anthropic SDK for Java, a contributor starts the server before testing. The test script, `./scripts/test`, then detects it and reuses it. The anthropics/anthropic-sdk-java repository offers two ways to launch the server, a background mode at 127.0.0.1:4010 and a foreground mode, both through `./scripts/mock`:

```sh
$ ./scripts/mock --daemon   # background, on 127.0.0.1:4010
$ ./scripts/mock            # or in the foreground
```